**Asked for `limit=1000` on a remote session's messages, got far fewer back. Is that the whole conversation?**

Look at `next_page` to find out. The Compliance API (Claude Enterprise only) can end a page early when the response reaches its size limit, so a short page proves nothing. The transcript is finished only when `next_page` is `null`.

Paging works as it does on the remote session list endpoint: pass the `next_page` value as `page` on the following request. `limit` defaults to 100, and 1,000 is the maximum.

```bash
curl --fail-with-body -sS -G \
  "https://api.anthropic.com/v1/compliance/apps/sessions/remote/cse_01WpQrStUvXyZaBcDeFgHjK6/messages" \
  -H "x-api-key: $ANTHROPIC_COMPLIANCE_ACCESS_KEY" \
  -H "anthropic-version: 2026-10-21" \
  --data-urlencode "limit=1000" \
  --data-urlencode "page=$NEXT_PAGE"
```

Here `$NEXT_PAGE` holds the previous response's `next_page` value.